A people-operations coordinator has a new hire starting next week who still lacks a buddy, a manager and an onboarding contact, plus several applicants to tag. She checks what Claude can do in Darwinbox. The Darwinbox MCP server's listed recruitment and onboarding tools include:

```
darwinbox_add_candidate_form
darwinbox_add_candidate_tags
darwinbox_are_shortlist_screen_enabled
darwinbox_blacklist_candidates
darwinbox_assign_recruiter
darwinbox_assign_buddy
darwinbox_assign_manager
darwinbox_assign_onboarding_spoc
darwinbox_assign_verification
darwinbox_activate_employee
```

Her assignments line up by name with `darwinbox_assign_buddy`, `darwinbox_assign_manager` and `darwinbox_assign_onboarding_spoc`, and the tagging with `darwinbox_add_candidate_tags`. Each action runs under her own Darwinbox role permissions, with a confirmation step before writes are filed. Her organization's enabled modules and tool visibility configuration decide which tools appear for her.